For MCP tunnels, the status on Claude Models on Google Cloud (Anthropic managed) is a plain "No". That differs from "unconfirmed", the status of Managed Agents webhooks on the same platform, where a test might show that the feature works. An application that depends on MCP tunnels can't run that part on the Anthropic-operated Google Cloud platform and needs the first-party Claude API surface or a different approach.